A boutique advisory firm vets acquisition targets, and a junior associate spends days pulling numbers out of public companies' regulatory filings. The firm's developer has started on a scraper so that a Claude-based assistant can quote those documents and show where each figure came from.

Before finishing the scraper, the developer should try the web search tool on the Claude API. On May 18, 2026, it began returning richer SEC filing data. The change made it easier to ground three kinds of work in primary sources with citations: financial research agents, earnings analysis, and due-diligence workflows. Vetting an acquisition target is a due-diligence workflow, and the filings are its primary sources. With the web search tool enabled on the assistant's requests, the associate can follow the citations to check the figures in a draft memo.